`allowManagedHooksOnly` and `allowedHttpHookUrls` are the two hook restriction keys in Claude Code managed settings. The first restricts which hooks run, and the second restricts HTTP hook URLs. Administrators deliver them like other managed settings, from the Claude admin console, a mobile device management (MDM) system, or a file on disk, as organization policy that takes precedence over local developer configuration.